**From HTTP status to Anthropic SDK error class**

Status `403` surfaces in the Anthropic SDK as `AnthropicForbiddenException` in C#, `PermissionDeniedException` in Java and PHP, and `Anthropic::Errors::PermissionDeniedError` in Ruby, with `PermissionDeniedError` as the base name. Status `402` surfaces as `AnthropicPaymentRequiredException` in C#, `PaymentRequiredException` in Java and PHP, and `Anthropic::Errors::PaymentRequiredError` in Ruby, with `PaymentRequiredError` as the base name. One class takes in every error of its status, so several linked billing errors (Claude Platform OAuth, beta) share a class. Go has no per-status classes: inspect `StatusCode` on `*anthropic.Error`.